A wholesale florist gets orders, questions and invoices by email, and she wants an AI agent to answer buyers, write to growers, and pass invoices on to her bookkeeper. Each of those actions maps to a message tool in AgentMail, a Claude marketplace connector that gives agents their own inboxes. A new email to a grower goes out with `send_message`. An answer to a buyer uses `reply_to_message`. An invoice reaches the bookkeeper through `forward_message`. To see what has come in, the agent calls `list_messages`, and `update_message` updates a message. Together these five tools cover the message operations that AgentMail exposes over MCP: send, reply, forward, list and update. The agent does all of this through tool calls from its AgentMail inbox.